# How to prepare managed Macs for Claude Desktop v6.6395.0

Claude Desktop v6.6395.0, released on 2026-11-17, included a breaking change for Macs that receive settings through configuration profiles. A Mac can have a machine (computer-level) profile and a user-level profile. With this release, the app began ignoring the user-level profile wherever a machine profile exists.

**Before updating**

1. Find the Macs that have both kinds of profile.
2. Move every user-level setting that you still need into the machine profile. Include retention periods.
3. In a third-party deployment, move the connection as well. On a Mac with a machine profile, a connection set only at user level stops working, and Claude usually opens the claude.ai sign-in page.
4. If you export profiles from Setup in a third-party deployment, expect a different kind of file. This release changed the `.mobileconfig` export to a machine profile.
5. Also in a third-party deployment, check whether Claude Code's managed settings, such as `forceLoginMethod`, restrict sign-in. Where they do, someone with no third-party setup yet can't use a Claude API key at first sign-in, and can't use Claude Console sign-in if those settings require another method. Setups in use and other providers keep working.

**After updating**

Read the diagnostic report, which lists the settings that were lost.

**Which build to plan for**

The next day's release, v6.6395.1 (2026-11-18), had no user-facing changes. Both builds bundled Claude Code 2.1.326, and both listed SSH host launcher contracts 1 (sessions) and 2 (plugin commands).